**Q: Where does Spark come into Common Room's compose-outreach skill?**

A: Spark is one of the research sources that the partner-built Common Room plugin draws on, and it appears in step three of the compose-outreach skill. When a Spark summary is available for the contact, the skill has Claude read the `sparkSummary` field for three things: persona, background and influence signals. Claude then uses them to set the tone and angle of the outreach. The step is marked "If Available", so it depends on the contact having a summary. It comes after the Common Room lookup and any web search, and before Claude picks the hooks for the messages.